**`append` and `fork` make no API call**

`thread.append(...)` and `thread.fork()` are local operations on the Claude SDK helper for message threads (beta), the same as `thread.update(...)`. The first adds messages to the helper and leaves them unsent. The second produces a copy of the thread, and that copy reaches the API only at its first turn.

```text
          add messages           copy the thread
C#, Go:   thread.Append(...)     thread.Fork()
PHP:      $thread->append(...)   $thread->fork()
Ruby:     thread.append(...)     thread.fork
Others:   thread.append(...)     thread.fork()
```